An automated dependency bot opens a pull request on a recipe app's Ruby backend, bumping Claude's Ruby SDK to 2.0.0. The developer is about to merge it like any routine update.

This bump changes which version of the Claude API the app talks to by default. On October 21, 2026, Anthropic released API version `2026-10-21`, together with SDK and CLI releases that send that version by default:

| Client | Version |
|---|---|
| Python SDK | 2.0.0 |
| TypeScript SDK | 1.0.0 |
| C# SDK | 13.0.0 |
| Go SDK | 2.0.0 |
| Java SDK | 3.0.0 |
| PHP SDK | 1.0.0 |
| Ruby SDK | 2.0.0 |
| `ant` CLI | 2.0.0 |

Anthropic published a guide to migrating to API version `2026-10-21`, which the developer should work through before merging. These releases also carried breaking changes independent of the API version, and they moved from the MIT License to Apache 2.0.